Opening the saved research for a migraine study, a biostatistician notices that many of the trials Claude looked at appear only in brief or not at all, and she asks whether something went wrong. Nothing did. Anthropic's clinical-trial-protocol skill, in the healthcare plugin, sets retention rules for its research summary file, `waypoints/01_clinical_research_summary.json`. Claude keeps structured summaries of the top 5-10 similar trials, the key FDA regulatory pathway information found during the regulatory research, and the design and endpoint recommendations. Full trial details beyond the summary are discarded. The file is expected to be about 10-15KB, and the skill describes itself as token-efficient, with modular development to stay within output limits. Complete eligibility text for any one trial is therefore not something the biostatistician should expect to find there.